For a wedding-planning assistant, conversations stretch over months. Its developer wrote a side script that asks a model to "sum up the chat so far" and pastes the answer in as a fake first message.

The Messages API offers a built-in version of this. On September 14, 2026, the Claude API gained on-demand conversation compaction, in beta with the `compact-2026-09-04` header. It works in two stages:

1. Send the messages to be condensed, along with the top-level `compaction` parameter. The API returns a signed `compaction` block that summarizes the messages you sent.
2. On later requests, send that block first, in place of those messages.

In the planner, months of talk about venues and caterers are replaced by one `compaction` block at the start of the history. The summarized messages are left out of later requests, and the side script can be deleted.